Two conditions together change where a company turns on safeguards for Claude: a Business Associate Agreement (BAA) with Anthropic plus Legacy Zero Data Retention (ZDR). With both in place, the existing organization must not be declared free of protected health information (PHI), whether through the account team or in the Verification Portal. A new organization is the place to use Enterprise Frontier Safeguards (EFS), which is in beta.